A folder holding weeks of collected articles, PDFs, screenshots and notes can become a cited brief in one request. In the example in Anthropic's Claude Cowork product guide, a competitive intelligence analyst connects `~/Research/competitive-landscape` and asks for a two-page brief saved as `competitive-brief.md` in the same folder. What comes back from Claude Cowork is structured markdown in which inline citations link every point to the file it came from. Anthropic's guide adds that one or two clarifying questions usually come first, covering audience, length or source priority.